**I'm writing a tagged union for the `agent` object on Managed Agents threads. How many variants do I need, and what's in each?**

Three. On a `SessionThread` in Claude Managed Agents (beta), `agent` is usually a resolved snapshot of the agent's config: `id`, `name`, `model`, `system`, `tools`, `skills`, `mcp_servers` and `version`.

Advisor threads, where the agent consults an advisor mid-turn, carry a two-field form:

```json
{"type": "advisor", "model": ...}
```

The third is the `inline` form, used for agents that a workflow or the coordinator defines. It is the session agent's config minus `id`, `version` and `multiagent`, with its own `name`, `description` and `system`. Your types should therefore treat `id` and `version` as present only in the snapshot variant.